Anika, a consumer lawyer working alone, wants Claude's drafts to sound like her own letters. Ahead of setting up Anthropic's litigation-legal plugin from claude-for-legal, she asks herself which files she should pull together.

The plugin's `/cold-start-interview` skill asks for seed documents, which are examples of the lawyer's own work that the interview learns from. For solo house style it requests three: a recent client update letter or email, an exemplar retainer or engagement agreement (a redacted copy is fine), and a hold notice if one was ever issued. If Anika arrives without a client-update exemplar or a retainer, Claude makes an offer: "If you didn't upload a client-update exemplar or retainer, want me to write your house-style rules up as a standalone memo you can reuse?"